Whiteboard sketches at a warehouse-software company show several ways to combine Claude models in a restocking agent, all meant to cut spend. Anthropic's measurements found exactly two shapes in which two models can beat one.

In the advisor pattern, a cheaper executor model runs the loop and consults a frontier model on hard decisions. It pays when the capability gap is wide and the executor actually consults. In the orchestrator pattern, a frontier model plans and delegates bulk work to cheaper workers. It pays only when there are many independent pieces to hand off.

Both are architecture changes and need validating as such, with pass rate and cost per task read together. Any design that routes a single conversation between models also cold-starts the prompt cache at the switch, and loses earlier reasoning where the new model cannot read the old one's thinking blocks.